The probe-sdk skill in the partner-built Zoom plugin for Claude lists four high-level scenarios for the Zoom Probe SDK. One is a pre-join diagnostics page shown before the Meeting SDK join action. Another is a support workflow that captures a structured report for customer troubleshooting. The third is a device certification flow for kiosk or controlled endpoint environments, and the fourth is browser capability gating for advanced media features. Details are in `scenarios/high-level-scenarios.md`.